Next to every plugin version, a music school's admin page is supposed to show where it came from. The developer was about to append the pipeline's name to each release note by hand.

The Plugins API for Claude Enterprise organizations already records this. A plugin or version created with an API key carries that key in `created_by`, as an `api_actor` with its `apikey_` ID. The Compliance API Activity Feed, which logs the organization's plugin writes, attributes them to the same actor, so the page can map one `apikey_` ID to one pipeline name and use it for both.

Versions that arrive through a Git synchronization are attributed differently. On the Activity Feed, their `claude_plugin_version_created` events name a `system_actor`, so the page should label those as synchronized rather than search for a matching key.